**AuthPlane + ID-JAG: do I need to turn something on?**

Not from v0.2.0 onward. AuthPlane is a self-hosted authorization server for MCP, and it accepts ID-JAGs through the JWT bearer grant, which has been enabled by default since v0.2.0.

An ID-JAG (Identity Assertion JWT Authorization Grant) is the token that an enterprise identity provider gives an MCP client in the MCP Enterprise-Managed Authorization flow. The client exchanges it for an access token at the authorization server's token endpoint using the `urn:ietf:params:oauth:grant-type:jwt-bearer` grant, and AuthPlane can be that authorization server. Its accepting role is listed as Available, the status for a production release with no pre-release label. Documented support covers accepting only, so plan on an enterprise IdP to issue the ID-JAGs.